**When a connector needs setup, how can I tell what's actually missing? And is the list of reasons fixed?**

Read the `setup` field of `BetaConnectorRequiresSetupErrorDetails`, returned with the `connector_requires_setup` error in the beta Connectors API on the Claude Platform. It names the input the connector needs:

- `url_choice`: a choice of URL.
- `organization_url`: an organization-specific URL.
- `oauth_client`: the organization's own OAuth client.
- `install_settings`: a choice of sign-in method or other install settings.
- `publisher_confirmation`: an owner's confirmation of its unverified publisher.
- `owner_account`: a signed-in owner's account.

The list isn't fixed, since values may be added. Whatever value you receive, familiar or new, the meaning is the same: an owner must enable the connector in claude.ai.